**Q: MCP tool timeout on a 3P Claude Desktop deployment. Configurable?**

Yes, through `mcpToolTimeoutSec`. Claude Desktop v1.37937.0 (2026-08-25) added this setting for third-party (3P) deployments. It determines how long a call to an MCP (Model Context Protocol) tool may run before it times out. The value is in seconds, and the default is 180 seconds, or three minutes. If your organization has a tool whose calls normally take longer than 180 seconds, set `mcpToolTimeoutSec` to a higher number. To cut slow calls off sooner, choose a lower one. Leaving the key unset keeps the 180-second default.